To finish sooner, the engineer behind a library-catalog tagging service pushes all test jobs into a single worker queue: sixty book records, each at three reasoning depths, picked up in whatever order workers free up. Input costs in the results jump around with no pattern.

Ordering matters when sweeping `output_config.effort` on the Claude API, because cost includes prompt cache reads, the input served from a previously cached prefix. Those reads are comparable between effort levels only if each level sees the sample the same way. He should fix one order for the sixty records, send all of them at the first effort level, and wait until that pass is complete before beginning the next level in the identical order. Levels are never interleaved. Afterward he compares the cache meters across levels and reports any material difference that remains.